**Building a grid of participant tiles with the Zoom Video SDK on iOS. They should come purely from what the SDK's delegate reports, correct?**

Correct, according to the Zoom plugin, a partner-built Claude plugin in anthropics/knowledge-work-plugins. The iOS design guidance in its video-sdk skill reads: "Render participant tiles from delegate-driven state only." Delegate-driven state is state updated by the Zoom Video SDK's delegate callbacks. In the plugin's architecture, those callbacks flow into the Session Store / Coordinator, the layer between the SwiftUI or UIKit interface and the SDK. The word "only" rules out drawing participant tiles from state that the delegate callbacks did not update.